**Decision Guide: Choosing a Component in the Corporate Legal Plugin**

The Claude marketplace listing for the Corporate Legal plugin shows seven included components: closing-checklist, dataroom-watcher, deal-team-summary, ai-tool-handoff, board-minutes, cold-start-interview and customize. This guide covers three common situations and the component that the listing matches to each.

**A board or committee meeting needs minutes.** Use board-minutes. It drafts the minutes in your house format, the format your organization uses. Upcoming board and committee meetings are detected automatically from your calendar, and the component will ask you for the agenda and for any slides or pre-read materials, so have those available.

**People on a deal need to hear what diligence has found.** Use deal-team-summary, which is meant for requests such as "brief the deal team". It aggregates diligence findings into a briefing, and the form depends on the reader: an executive summary serves leadership, and a working summary serves the team.

**One setting in your practice profile is out of date.** Use customize instead of repeating the entire cold-start interview, the setup interview run by cold-start-interview. It guides you through changing your corporate practice profile one item at a time. A different escalation contact, a revised risk posture or a change in active modules all fall within what it adjusts.